**Choosing the right mapping when roles sync from the company directory**

Yusuf manages the identity provider at an airline, and Claude roles come from directory sync with group mappings. He wants senior administrators to hold full admin rights while their models and connectors follow group rules. His first instinct is to map their identity provider group to Owner.

That mapping would defeat the goal, since Owners skip custom roles. The feature he needs on the Claude Enterprise plan is Owner access (beta), a permission that gives a custom role all the admin permissions of an Owner. It applies only to users whose role is "Custom" and who are in a group assigned to the role.

With group mappings enabled, the sync owns each member's role. Yusuf therefore maps the administrators' identity provider group to "Custom" rather than Owner.